Storing a setup token on Helm takes a delete followed by a create. A Claude Enterprise MCP tunnel install does this when its certificate authority came from setup and it is getting credentials for the correct tunnel. Any existing Secret is removed first, and the token arrives through standard input under the key `setup-token`:

```bash
kubectl -n mcp-tunnel delete secret tunnel-setup --ignore-not-found
(
  printf 'Setup token: '; read -rs TOKEN; echo
  [ -n "$TOKEN" ] && printf %s "$TOKEN" |
    kubectl -n mcp-tunnel create secret generic tunnel-setup \
      --from-file=setup-token=/dev/stdin
)
```

For a differently named install, swap out `mcp-tunnel`. The output `secret/tunnel-setup created` confirms that the `tunnel-setup` Secret now exists.